**`NODE_EXTRA_CA_CERTS` in Claude Code connection errors**

`NODE_EXTRA_CA_CERTS` is the fix that Claude Code's in-session errors began to name for an untrusted corporate CA (certificate authority) in version 2.1.273 (September 15, 2026). It was one example of a broader improvement: SSL certificate errors and proxy connection errors shown during a session were rewritten to give both the error code and what to fix.